**Q: Once Claude finishes building my plugin in Cowork, what's the file called and how do I get it?**

The file name comes from the manifest. Under Anthropic's create-cowork-plugin skill, Claude uses the plugin's `name` from `plugin.json` for the packaged `.plugin` file, so a plugin named `code-reviewer` is delivered as `code-reviewer.plugin`. The skill says the file will appear in the chat as a rich preview. From that preview you can browse the plugin's files and accept the plugin by pressing a button. Delivery is the last step of Phase 5 (Review & Package), after the structure has been validated.